A nurse named Joaquín hears a colleague praise a company he knows nothing about. Before forming an opinion, he would like a basic picture of the business and a sense of what professional researchers think its shares are worth. The Webull plugin for Claude has three tools on these subjects. Two concern analysts: `get_analyst_rating` and `get_analyst_target_price`. The third, `get_company_profile`, concerns the company itself. The plugin links a user's Webull account to Claude, and its Claude marketplace listing states that analyst ratings and price targets are among the things a user can ask about in chat. With his account connected, Joaquín can name the company and ask Claude for its profile, its analyst rating and its price target.